Leadership at a design agency asks the IT administrator where the Claude budget goes: chatting, coding, the browser, or Slack. He has only a lump sum.

The Claude API's Get Cost By Dimension endpoint (`GET /v1/organizations/analytics/cost`) answers this when product is in `group_by[]`. It is in beta and needs `anthropic-beta: analytics-usage-cost-2026-08-24`. Each row's `group.product` then names the product surface that produced the cost. Values include `chat`, `claude_code`, `cowork`, `office_agent`, `claude_in_chrome`, `claude_design`, `claude_tag`, `chat_cowork_unified`, `claude_meetings`, `science`, and `cc_security_autopatch`. `claude_tag` is Claude Tag, the Claude product in Slack, and `cc_security_autopatch` is work that Claude Security runs for the organization.

If he doesn't group by product, the field is null. His chart also needs room for leftovers: grouped rows can be null when usage cannot be attributed to a known surface, and some unattributed usage is reported as "other".